A managing partner at a mid-sized firm keeps hearing the same three complaints from her practice heads: the files are harder than they used to be, clients want answers sooner, and open positions take longer to fill. She wonders whether this is her firm's problem or the profession's.

The foreword of Anthropic's guide "Claude for the legal industry" treats it as the profession's. It argues that law is at an inflection point, with more complex matters, clients who expect faster turnaround, and harder hiring. It also argues that AI has matured from a curiosity into a practical tool that can help with all three pressures. Anthropic's stated view is that firms and legal departments that adopt AI thoughtfully now will be better positioned for what comes next.